The `build-agent` skill in Anthropic's Small Business plugin gives Claude a rule about vocabulary when it writes a new skill for a business owner: "Do not write it in generic business language." The new skill should use the owner's own words, because otherwise the owner won't trust it. As an illustration, if the owner calls a document "the carrier file," the skill that Claude writes also says carrier file.